Stable core cloud services, with no networking or DNS issues, were part of why one company picked Claude on Google Cloud. The assessment is that of Igor Ostrovsky, CTO of Augment Code, as quoted in an Anthropic customer case study. He also credited Google Cloud with letting Augment adapt quickly to changes. For experimenting with models, the company draws on several Google Cloud services.